Once an application adopts the Model Context Protocol (MCP), its own server stops executing tools directly, because that responsibility sits with the MCP server. So when Claude replies that it needs to call a tool, the application server hands the work off. It passes the request, with the arguments Claude chose, to the MCP client and asks the client to get the tool run.